Expecting a short sample, a developer on a warehouse-robotics dashboard sets a limit of 20 on a session's event list and still receives far more than 20 events. List endpoints in the Anthropic CLI (`ant`) auto-paginate, and `--limit` only sets the server page size, so the CLI keeps fetching pages of that size. The flag that caps the total number of results is `--max-items`.

```sh
ant beta:sessions:events list --session-id session_01... --max-items 20 --format json
```

This returns at most 20 events in total. The `--format json` flag matters at a terminal: with no `--format`, a list command opens the interactive `explore` TUI, which ignores `--max-items`. In a script, `--format jsonl` is the format to use for lists.